Adding a `diagnostics` object to a Claude Messages API request carries no risk that the diagnostic work will hold up or break the call. Missing information shows up in the response as a value, not as a failure. An unfinished comparison yields `cache_miss_reason: null`, and information that is not available yields the type `unavailable`. This behavior is what best-effort means for cache diagnostics, the feature that identifies why a prompt cache miss occurred.